**List Bundles as the way into per-channel access**

List Bundles, in the Claude Tag API (beta, Claude Enterprise organizations only), is where an audit of one Slack channel's access has to begin. A Bundle is a named set of access, such as connectors and repositories, and no endpoint returns the Bundles of a particular channel or workspace. After List Bundles, request each Bundle's targets (its attachments to channels and workspaces), then match those targets back to the channel under review.